**One TypeScript configuration for an MCP App's server and UI**

Server code sits in the root of a hand-built MCP App project and UI code sits under `src/`, so the TypeScript configuration has to reach both. The patterns `"include": ["*.ts", "src/**/*.ts"]` do that. To fit with Vite, this Model Context Protocol project sets `"module": "ESNext"` and `"moduleResolution": "bundler"`, with `"target": "ES2022"` for modern JavaScript. The remaining compiler options are `"strict": true`, `"esModuleInterop": true`, `"skipLibCheck": true` and `"outDir": "dist"`. These settings all belong in `tsconfig.json`.